Ten minutes before a call, a solo advisor needs to find a client's account and check who owns it and what it is worth. He wonders whether Claude will stop to ask permission at each step.

In Anthropic's Claude for Financial Advisors plugin, the rules for report-only portfolio systems say these lookups go ahead. A report-only system is one whose tools identify households and accounts, look up a current value and run reports, but return no structured holdings. The actions that need no confirmation are searching for a household or account, looking up its current value, owner or address, listing the reports on offer, and reading a report's parameters. The reason is that all of them are reads. The line falls at running a report, which is a job in the system and is confirmed with the advisor first.